**Q: I had @Claude delete one of its Slack messages. I assume that wipes it everywhere, including the replies under it, and that I can get it back if I change my mind?**

Those assumptions don't hold. When Claude Tag deletes one of its own Slack messages at someone's request, three things apply:

* The deletion is permanent, so you can't get the message back in Slack.
* If the deleted message started a thread that has replies, Slack keeps those replies.
* Removing the message from Slack doesn't remove it from the session's transcript.

Claude can delete only messages posted by the conversation's current session, and it does so only when someone in the conversation explicitly asks.